**Q: I'm new to MCP apps. How does my widget find out the chat app's colors, fonts and current view so that it doesn't look out of place?**

The host shares this through its host context, which a widget built with `@modelcontextprotocol/ext-apps` reads with `app.getHostContext()` after `connect()`. The `build-mcp-app` skill in Anthropic's `mcp-server-dev` plugin lists these fields, among others:

- `theme` is either `"light"` or `"dark"`.
- `styles.variables` holds the host's CSS tokens. Pass them to `applyHostStyleVariables()` so your colors and fonts match the host chrome.
- `displayMode` is the current mode, and `availableDisplayModes` tells you which targets are valid for `requestDisplayMode`, the call that asks the host to switch between `"inline"`, `"pip"` and `"fullscreen"`.